The dcf-model skill in Anthropic's financial-services repository takes the number formats for its Excel discounted cash flow (DCF) models from the standards of the xlsx skill, which it uses for spreadsheet work. Years are text strings, so a year reads "2024" and not "2,024". Percentages use `0.0%`, one decimal place. Currency uses `$#,##0` for millions and `$#,##0.00` for per-share values, and large numbers use `#,##0` with a thousands separator. Headers must always state the units, as in "Revenue ($mm)".